**Q: Apart from transactions and cards, what else do the admin tools in Navan's Claude plugin cover? I care mostly about overall spend and who's under which policy.**

Six more tools with the `expense___admin_` prefix appear in the Navan plugin's Claude marketplace listing, and they split into two groups of three.

For spend and funding:

- `expense___admin_summarizeSpend`
- `expense___admin_listSpendAnalysisOptions`
- `expense___admin_listCreditLineFundInformation`

For users and policy:

- `expense___admin_readUser`
- `expense___admin_readUsers`
- `expense___admin_readUserPolicy`

By name, the first group covers summarizing spend, listing options for spend analysis and listing credit line fund information. In the second group, `readUser` and `readUsers` are separate tools, singular and plural, and `expense___admin_readUserPolicy` is the one listed tool with "policy" in its name.